Trying a new Agent Skill on Sonnet alone leaves two Claude models untested, since Haiku and Opus need to be covered as well. Model coverage isn't the whole requirement either. Before sharing the Skill, its author should also have built three or more evaluations, exercised the Skill in real usage scenarios and, where a team is involved, worked in the team's feedback. Together these four requirements form the Testing part of the checklist for effective Skills.